By the time a moving-company quote calculator's Claude Haiku 4.5 agent asks for outside input, it has already written four files around a misreading of the ticket. The developer wants the question raised sooner, though not before the agent has seen the code.

The advisor tool (beta, header `advisor-tool-2026-03-01`) lets this executor consult a stronger advisor model, and Anthropic's Haiku coding prompt fixes the order: look around, consult, then act.

```text
Call advisor BEFORE substantive work -- before writing, before committing to an interpretation, before building on an assumption. If the task requires orientation first (finding files, fetching a source, seeing what's there), do that, then call advisor. Orientation is not substantive work. Writing, editing, and declaring an answer are.
```

The reasoning is that the first call carries most of the advisor's value, since the approach has not yet crystallized. This paragraph belongs to a block that replaces the standard timing and advice blocks on predominantly coding or write workloads.